**If an MCP server with emit-only events restarts, can clients resume from their old cursor and get what they missed?**

They can't. Under the non-normative SDK guidance of SEP-3415, the MCP Events Extension created 2026-10-05, an emit-only event type (one for a push-only upstream, with no check function) serves polls from an in-memory ring buffer. Its cursor, the marker that a client uses to resume, is a sequence number local to that buffer and scoped to the server process. A restart therefore invalidates every cursor. Clients receive `truncated: true`, which signals that events were skipped, together with a fresh cursor to continue from. Events emitted while the server was down cannot be recovered. That limit matches the guarantees that a push-only upstream itself gives, and it keeps the server author's work to one `emit()` call per upstream event.